Nightly data-cleanup jobs at Hassan's logistics company run in small containers, and some mornings a session transcript is missing lines. He suspects storage but has no signal from the agent to confirm it.

With Claude Code v2.1.317 or later, the TypeScript Agent SDK delivers `SDKSessionWritesLostMessage` (`type: "system"`, `subtype: "session_writes_lost"`) when Claude Code couldn't save changes because the disk or disk quota was full. Its `error_code` is `"ENOSPC"` or `"EDQUOT"`. The `lost` array says what wasn't saved: `"transcript"` for part of a session transcript, `"global_config"` for `~/.claude.json`, or both. The optional `transcript_session_ids` lists the sessions whose transcripts lost lines.

```typescript
// inside the loop over query() messages
if (message.type === "system" && message.subtype === "session_writes_lost") {
  console.error(message.error_code, message.lost, message.transcript_session_ids);
}
```

Hassan should free up space before the next run.